The doc-coauthoring skill lives at `skills/doc-coauthoring/SKILL.md` in Anthropic's GitHub repository anthropics/skills. A skill is a folder of instructions, scripts and resources that Claude loads dynamically for a specialized task, and this one guides users through a structured workflow for co-authoring documentation. It covers documentation, proposals, technical specs, decision docs and similar structured content. According to its description, the workflow helps users transfer context efficiently, refine content through iteration and verify that the doc works for readers.